"I'll use trailing 12 months unless you say otherwise" states a choice, while "Is trailing 12 months the right window, or is there a prior brief to measure from?" asks one. Claude is told to use the second form for every open point that an alternative-investments brief was written around without waiting for an answer. The questions go into the file and are repeated in chat, with chat never substituting for the file. They sit under the heading "For the advisor" in output from the /alts-brief skill in Anthropic's Claude for Financial Advisors plugin.